**Put the cases where the reviewer already looks**

People read what appears in tools they open anyway. So when someone has a viewer, a favorite notebook or a house markdown style for inspecting a Claude app's prompts and transcripts, the eval's proposed inputs belong there. Without such a habit to match, `/claude-api build-eval` falls back on two formats of its own. Cases already in the eval's results row shape can go through the report builder, which produces `report.html`. The default is a markdown file.